A 5% gap is the tightest percentage trigger and applies to actual vs forecast. The bar rises to 10% against budget, 15% against the prior period and 20% for sequential month-over-month movement. Crossing the percentage is enough to prompt an investigation, and so is crossing an organization-specific dollar amount, because the trigger is "Either exceeded." These recommendations come from the threshold framework in variance-analysis, a skill in Anthropic's finance plugin.